`detect.py`, the port-discovery script of the m5-onboard skill in the cwc-makers plugin, has a backstop for a Windows PATH problem. On Windows, `pip install --user esptool` places the executable of esptool, the firmware-flashing tool, in `%APPDATA%\Python\Python3XX\Scripts\`. If that directory is missing from PATH, pip prints a warning and nothing else picks up the install. The script looks in the directory directly, so the skill keeps working with M5Stack devices even when PATH has not been fixed.